A data analyst inherits a monitoring page on which one chart is broken and the colors clash from chart to chart. He would like an assistant that makes the changes itself. Grafana Assistant, the Claude-powered assistant from Grafana Labs, has specialized tools for acting inside Grafana. According to Anthropic's Grafana case study, it uses them to query metrics, navigate between Grafana views, fix problematic panels and adjust visual elements such as color schemes across multiple panels simultaneously. Panels are the individual parts of a dashboard. For the analyst, the relevant tools are the one that fixes a problematic panel and the one that changes a color scheme on several panels at once, and he can ask for both in natural language.